After a developer turns effort up on a Claude Fable 5 agent, its status line may refresh less often. The same thinning shows up when the agent strings together a long run of tool calls. Both are expected on the models that support progress updates, the notes written between tool calls and shown in beta on the Messages API: Claude writes fewer of them at higher effort and in long chains of calls.